Get Activity Summaries is a beta analytics endpoint of the Claude API, called as `GET /v1/organizations/analytics/summaries`. It reports activity for a whole organization over a range of dates, with one summary per day. Two conditions apply to every call: the organization must be on a Claude Enterprise plan, and the request must be authenticated with an API key that has the `read:analytics` scope.